**I'm new to Anthropic's Tunnels API. How do I add a certificate to one of my tunnels, and then check which certificates it has?**

Certificates sit under the tunnel they belong to, at `/v1/tunnels/{tunnel_id}/certificates`. Sending a POST to that path is Create Tunnel Certificate, and sending a GET to it is List Tunnel Certificates, which lists that tunnel's certificates. The `{tunnel_id}` placeholder is the ID of your tunnel. Because the Tunnels API is in research preview, include the `anthropic-beta: mcp-tunnels-2026-06-22` header on both requests, and expect that the API may change without a deprecation period.

```
POST /v1/tunnels/{tunnel_id}/certificates
GET  /v1/tunnels/{tunnel_id}/certificates
```